Admins who want Claude to read a github.com repository from Slack without being able to push or comment can choose a read-only level for it. That level was added to the admin settings of Claude Tag in Claude Code 2.1.341. The Slack product left beta a few versions later: the notes for Claude Code 2.1.345 record Claude Tag as generally available on Team and Enterprise plans.